A developer who wants another model to take over a refused Claude API request has two documented mechanisms to choose from. One is to set the `fallbacks` field in the request, which Claude Platform calls server-side fallback. The other is to use middleware provided in the SDKs, and that approach goes by the name client-side fallback.